The built-in browser in Claude Cowork lives in the Claude Desktop app. Claude can use it only while Claude Desktop is open and online, even though the Cowork session itself runs in the cloud. As long as that condition holds, the built-in browser is also available in Cowork on web or mobile. A user can start a task on desktop and keep steering it from Claude on the web or from Claude Mobile, provided the desktop app stays open.